**Briefing: what the Common Room Contact Signals guide contains**

*Where it lives.* The Contact Signals Interpretation Guide is a reference file belonging to the contact-research skill of the Common Room plugin. The plugin is partner-built and sits in Anthropic's knowledge-work-plugins repository on GitHub, where the file's path is `partner-built/common-room/skills/contact-research/references/contact-signals-guide.md`. According to its README, the plugin connects Claude to Common Room's MCP server and provides ten skills for common rep workflows.

*Signal types.* A contact signal is an observed action, pattern or change concerning a person at an account. The guide groups these into three types, namely activity signals, relationship signals and job/professional signals, and gives an interpretation for each signal in a table.

*Personas.* After the signal tables comes the Spark persona classification, which names five roles that a contact can occupy. They are Champion, Economic Buyer, Technical Evaluator, End User and Gatekeeper.

*Conversation starters.* The guide closes with a standard for opening a conversation. In its words, "A strong starter references something specific, shows homework, opens a door without forcing one, and connects to value." Two templates illustrate the standard. The first mentions a question that the contact asked in the community about a topic, points to a just-released feature that addresses it, and asks whether a walkthrough would be useful. The second observes that the team's usage of a feature jumped last month and wonders whether the team is running into a common blocker at that stage. Both use bracketed placeholders: [topic] in the first, and [feature] and [common blocker] in the second.